**Q: What's actually on the agenda of the MCP Scientific Computing Interest Group?**

The initial agenda of the Scientific Computing Interest Group, a Model Context Protocol (MCP) community group, has three discussion topics, and each has the status Open. The first is a quantities extension, concerning units, dimensions and semantics in tool schemas. The second is reproducibility, concerning provenance and versioning metadata for computed results. The third is standards interoperability, which is about relating MCP to existing scientific formats and vocabularies. None of the three has a champion listed. The list is not exhaustive and will evolve as the group identifies new areas of interest, so other scientific and engineering subjects can be added.